**Listeners across the life of an embedded Zoom meeting**

A React Native app built on the Zoom Meeting SDK depends on event handlers from start to finish. The React Native preflight runbook in the partner-built Zoom plugin for Claude addresses them at each stage.

Handlers appear at the very beginning. In the runbook's lifecycle, registering them belongs to the first step, together with initializing the SDK. Authentication of the SDK session or token is second, joining or starting the meeting or webinar with role-appropriate credentials is third, and the fourth step is handling in-meeting events along with network and media state updates.

While the meeting runs, three rules apply. Changes in meeting or session state should be correlated with the participant's identity and role. Reconnect transitions and waiting-room transitions should be handled explicitly. Callback, promise and event handlers should be kept idempotent, meaning that running one again has no additional effect, so that duplicate actions are avoided.

At the end, the app should leave the meeting and release SDK resources cleanly. Listeners and subscriptions are to be removed during teardown of the component or the app. The same runbook step covers upgrades and says to re-check the quarterly version enforcement windows before release updates.

Mistakes in attaching or removing listeners have a recognizable symptom. The runbook's fast decision tree traces random event behavior to two causes: listeners attached multiple times, and listeners detached too early.